**Q: Two things I want in Claude Code: a hook for only my custom subagent, and one for only automatic compaction. Are both possible?**

Both work with the `matcher` field, which restricts a hook to certain occurrences of its event.

For subagents, which run tasks in isolated contexts, `SubagentStart` and `SubagentStop` match on agent type. The values are the same for both events: `general-purpose`, `Explore`, `Plan`, or the name of a custom agent. Put your agent's name in the matcher and the hook ignores the other types.

For compaction, `PreCompact` and `PostCompact` match on what triggered it, either `manual` or `auto`. Setting `"matcher": "auto"` on one of those events gives you a hook for automatic compaction only. Omit the matcher and the hook fires every time the event occurs.